The samples validation reference is a file, `samples-validation.md`, in the contact-center skill of the partner-built Zoom plugin for Claude, kept in the anthropics/knowledge-work-plugins repository. It records lifecycle and architecture checks of Zoom Contact Center against five references. Three are web samples on GitHub: zoom/ZCC-Zoom-App-Advanced-Sample, zoom/zcc-javascript-quickstart and zoom/zcc-nextjs-sample. The other two are native packages, `ios-zccsdk-5.2.0.zip` for iOS and `android-zccsdk-5.2.0.zip` for Android.